**Getting subprocesses ready before traffic arrives**

A persistent container that hosts long-running Claude Agent SDK sessions can warm up its `claude` CLI subprocesses before requests come in. In the TypeScript SDK, the right call depends on when the session's working directory becomes known. If the directory is only revealed by the session's first request, the call to make is `prewarm()`. Otherwise, pre-warming ahead of traffic is done with `startup()`.